Priya maintains an internal tool at a logistics firm, and she wants its settings screen to offer a dropdown of the Claude models that are available instead of a list typed in by hand. Once a colleague picks one, the tool should look up that single model.

The Claude API's Models API covers both steps, with one endpoint for each. List Models lists the available models, which fills the dropdown:

```
GET /v1/models
```

Get a Model gets one specific model, identified in the path:

```
GET /v1/models/{model_id}
```

Priya calls the first endpoint to build the list. After a selection, she replaces `{model_id}` with the chosen model's ID and calls the second. Both endpoints use the `GET` method.